`devices`, `location`, `sensor_data` and `virtual_controller` are four subpaths of `/rooms/{roomId}` in the Zoom Rooms API, per the Rooms reference in the Zoom plugin for Claude (anthropics/knowledge-work-plugins). The first lists a room's devices. The second changes the room's location and is the only one of the four that uses `PUT`. The third gets Zoom Room sensor data, and the fourth gets the Zoom Rooms virtual controller URL.

```
GET /rooms/{roomId}/devices              listZRDevices
PUT /rooms/{roomId}/location             changeZRLocation
GET /rooms/{roomId}/sensor_data          getZRSensorData
GET /rooms/{roomId}/virtual_controller   getWebzrcUrl
```